**Why a policy log shows fewer entries than the session had actions**

Suppose you log each call to your URL check and compare it with what the agent did: opened a site, clicked a button, reloaded, went back. Only the first action appears. The SDK for Claude's beta browser toolset (Python or TypeScript) consults `url_policy` / `urlPolicy` for the `navigate` member and no other, and it makes an exception within `navigate` for `"reload"`, `"back"` and `"forward"`.